**Delivering finished work along with new answers**

A recipe site's assistant is generating a nutrition analysis in the background when Claude requests an ingredient lookup. The analysis finishes at about that moment. The developer's code parks it in a queue for a separate request.

Async tools on the Claude Messages API need no separate trip. Whenever the loop answers tool calls, late results that are ready go in the same `user` message. A late result is the final result of a call that earlier got a running result; a first result is the initial answer to a new call. Anthropic's Python example puts first results ahead of late ones:

```python
add_results([*first_results, *late_results])
```

`add_results` is an application helper that writes the results into one `user` message in `messages`. The lookup's answer and the finished analysis thus reach Claude in a single request. The model must support async tools.